**Q: New to this. How do I get Claude Code to pass something to my other session? Do I have to write out the exact message?**

Just tell Claude what the other session should know or do. With cross-session messaging in Claude Code, your prompt is an instruction, and Claude composes the message that is actually sent. To check on a job, you could type:

```text
Ask the session running in my other terminal whether the migration finished
```

You can also leave the content entirely to Claude:

```text
Explain what we just did to the session working on the payments API
```

Neither prompt is forwarded as the message itself. Because Claude does the writing, the text that reaches the other session varies, so expect a summary in Claude's words.